**Troubleshooting: finding help for a move to a newer Claude model**

*Symptom: No guide devoted only to Claude Mythos 5.2 appears among the Claude Platform migration guides.*
Mythos does not have a standalone guide. Anthropic covers Claude Mythos 5.2 in one combined migration guide with Claude Fable 5.2, so that is the one to open. The same answer applies to someone hunting for a guide about Claude Fable 5.2 alone. Standalone guides exist for the other three models: Claude Opus 5.6, Claude Sonnet 5.6 and Claude Haiku 5.5.

*Symptom: A search for a Haiku migration guide at version 5.6 finds nothing.*
The search assumes that Haiku carries the same number as Opus and Sonnet, and it does not. The Haiku model with a migration guide is Claude Haiku 5.5. Version 5.6 belongs to Claude Opus and Claude Sonnet, and Claude Fable and Claude Mythos are numbered 5.2. Repeating the search with the correct pairing of family and number leads to the guide.

*Symptom: The right guide is open, but the migration has run into a problem.*
Three references can be checked alongside the guide. The API overview holds detailed specifications, the Models overview offers performance comparisons, and the Claude Platform release notes record API updates. Developers can also contact Anthropic support about any issue that they encounter while migrating.